**Did someone link a stranger's project?**

A developer at a library-catalog vendor typed the company's Google Cloud project ID into Anthropic's Verification Portal, verified, and clicked **Done**. A colleague later saw a different identifier on the entry and worried that the wrong project had been linked. That would matter, since you can't unlink an account yourself.

The difference is expected. When you link a Google Cloud project, the portal asks for the project ID, not the project number. Once the link is made, it lists the project by its project number, not by the ID that you entered. The colleague should compare the displayed value with the project's number. If the two match and the status on the account's page is **Linked**, the intended project is linked.